A finished research plan should combine its parts without duplicating them, convey choices rather than only facts, and carry real enthusiasm. It should be revisited quarterly as it evolves, fit the researcher's values and career, account for contingencies, and be clear enough to pitch to anyone. Those seven expectations are the key principles stated in Skill 8, Integration and Synthesis, the final individual skill in the Bio-Research plugin's scientific-problem-selection skill.